Similar benchmark scores do not mean two Claude models behave alike in practice. Anthropic said on July 24, 2026 that larger models tend to show more wisdom, creativity and writing skill in real-world situations, giving Fable as the larger example and Opus as the comparison. Since coding, long-running agents and knowledge work are strengths of both, Anthropic lets a team's own evals or internal testing decide. Meeting the quality bar with Opus means its speed and price may favor keeping it, while seeing Opus struggle on some tasks points to Fable.